Renaming an active agent in the Claude Managed Agents beta leaves its system prompt, tools and skills as they were, and produces a new version of the agent. Both effects come from how an agent update works: whatever the request omits is preserved, and a change to the configuration creates a new version. A request containing only `name` is therefore enough. The same request aimed at an archived agent fails, since the API rejects updates to agents that are archived.